After moving a board of translation-review agents from Docker Compose to Kubernetes, a subtitle studio's engineer reuses her old test-email command with the old file path. Self-hosted Claude Managed Agents keeps the `cma-server` binary in a different place in each deployment, so the `check-mail` command has two forms.

Kubernetes:

```bash
kubectl -n cma-server exec deployment/cma-server -- /usr/local/bin/cma-server check-mail \
  -config /etc/cma-server/config.yaml -to user@example.com
```

Docker Compose:

```bash
docker compose exec cma-server /opt/cma-server/bin/linux_amd64/cma-server check-mail \
  -config /etc/cma-server/config.yaml -to user@example.com
```

On an Arm host, the Docker Compose path uses `linux_arm64` in place of `linux_amd64`. On Kubernetes, names can differ when the values file has `earlierNames: true`. Either form reports whether the SMTP server accepted the test email, and she replaces `user@example.com` with each recipient's address in turn.